# Connector text that travels through files

In some organizations, Claude can move connector text through a file and not write it into the conversation. A remote session transcript from the Compliance API (Claude Enterprise organizations only) then normally carries that text as extra `text` entries at the end of the `tool_result` block. A scanner must read tool inputs and tool results alike. Transcripts of local sessions, which run on users' machines, have no such entries.

The mechanism works in two directions.

| | Text sent to a connector | Connector result saved to a file |
| --- | --- | --- |
| What stands in for the text | `sha256:<hash>:<path>` in the `tool_use` block's `input`, replacing a long text argument | The file's path and a short preview in the result |
| First line of an entry | `[Text from file sha256:<hash>:<path>]` | `[Text from file <path>]` |
| Number of entries | One per reference | One or more |
| Hash available for checking | Yes, in `input` | No |

Entries are not guaranteed. For outgoing text, one can be absent if the call was denied, if the user stopped Claude while it was running, if the text was edited before it was sent, or if the session ran on a self-hosted runner pool. File uploads and attachments use a similar reference and never receive an entry. For saved results, entries can be absent when, for example, the result was too long to show in the conversation.

Since any tool can output text that resembles an entry, the first line proves nothing. Outgoing text is confirmed by hashing an untruncated entry's UTF-8 text after its first line with SHA-256 and matching the result against `input`.